Scoping comes first, research second, writing third and follow-up last: that four-step order is how Claude is told to produce a competitive analysis brief in Anthropic's product-management plugin. The questions to the user precede any information gathering, and the offers of extra material arrive only after the brief exists. The skill that defines this workflow is named competitive-brief.